Midway through checking a new regime against company policy, a privacy counsel at a logistics company sees that his research tool found very little. He wants to know what choices he has for continuing.

The reg-gap-analysis skill of the privacy-legal plugin, in Anthropic's claude-for-legal repository, scripts what Claude should say when coverage is thin:

> "The search returned [N] results from [tool]. Coverage appears thin for [regime / topic]. Options: (1) broaden the search query, (2) try a different research tool, (3) search the web — results will be tagged `[web search — verify]` and should be checked against the issuing authority before relying, or (4) flag as unverified and stop. Which would you like?"

The bracketed parts are filled with the result count, the tool and the topic. If he picks the third option, he should check the web results against the issuing authority before relying on them.